**Letting a session run with no spend ceiling**

A Claude Managed Agents session that was created with a budget can be released from it completely, which also restarts whatever the cap had paused. The change is visible in the resulting `session.updated` event, where the `budget` field comes through as `null`. It cannot be undone, since that session can never take a budget again. In the Managed Agents beta, the request is a session update with `"budget": null`, written in the Python SDK as:

```python
client.beta.sessions.update(session.id, budget=None)
```